**When organization-billed Slack DMs to Claude run out**

A Slack member with no connected Claude account can message Claude one-to-one at the organization's expense only until the first of three thresholds arrives: 50 sessions, $50 of usage, or 7 days since the first of their DMs that billed the organization. If the organization's **Default spend limit** is under $50, that lower amount replaces the $50 figure. Hitting a single threshold is enough to end organization-billed answers for that person. These are Claude Tag's per-member limits on direct messages from members without a Claude account.